**Two Claude Code sessions, same repo, overlapping files. How do I stop them from clobbering each other?**

Put them in worktrees. A worktree gives a session its own git checkout, so each parallel session edits a private copy of the files. Use them for the sessions you run yourself. If you dispatch a session from agent view (the research-preview screen opened with `claude agents`), it moves into its own worktree before making any edits, and each subagent you spawn can have one as well. Worktrees only provide isolation and aren't a way of running agents. One exception matters: agent teams don't isolate teammates in worktrees, so there you assign each teammate different files.